A token in a request URL can end up in Claude's context if your application forwards browser logs unfiltered. Console and network entries are page-controlled and frequently carry secrets of this kind, so strip out credential-like values that Claude shouldn't see and shorten very long entries before sending the tool result. The advice applies to the two members of the Claude API's browser use tool that deliver these logs, `read_network` for network requests and `read_console` for console entries. Both members stay disabled unless you enable them in the toolset's `configs`.